To make a Model Context Protocol (MCP) server available in Claude Code, you supply two pieces of information: what the server should be called and how to launch it. The label is your own free choice, while the launch part is whatever command starts that server. Both go, name first and start command second, to `claude mcp add`:

```bash
claude mcp add documents uv run main.py
```

Here `documents` is the chosen label, and the remaining words launch the server.